Claude Code cloud sessions is a capability in Claude Enterprise custom roles that lets members run Claude Code sessions in the cloud. Two other features depend on it. When it is off, members also can't use Claude Code remote control, which controls sessions on their own computer from claude.ai/code or Claude Mobile, and they can't start fixes in Claude Security.